The Nimbus Land plugin on the Claude marketplace has three parts, according to its listing. One is the Nimbus Land connector. Another is a skill that tells Claude how to use that connector. The third appears in Claude Code: a card that shows each deploy as it happens. Together these support the plugin's purpose of putting a user's artifact, page or project online and then checking, debugging and configuring it.